**Worked example: a trip-planning assistant gains tools at turn 12**

A trip planner on the Claude API starts each conversation with a small `tools` array and relies on the prompt cache. At turn 12 the user asks about trains, and the app needs a rail search tool.

**Adding the tool.** The app leaves `tools` alone. It sends the `inline-tools-2026-09-15` beta header and a mid-conversation system message with a `tool_addition` block that carries the whole definition:

```
tool: {"type": "tool_definition", "definition": {...}}
```

This beta arrived on September 22, 2026. The same mechanism changes a tool's schema or moves a server tool to a newer version, and the prompt cache stays valid. The header also covers adding and removing tools by reference.

**Adding an MCP server.** At turn 15 the app brings in a hotel provider's MCP toolset as the definition. One header isn't enough here, so it also sends the MCP connector's `mcp-client-2026-09-15` beta header. The response includes an `mcp_tool_listing` block with the tool list fetched from that server. The app sends the block back, which pins the list.

**Watching the cache.** The developer also wants cache diagnostics. No third header is needed: the feature left beta on the Claude API on September 23, 2026, and the `diagnostics` object opts a request in. Requests that still send `cache-diagnosis-2026-04-07` work as before.

Starting at turn 12 would be too late for the first comparison. A change on September 9, 2026 limited fingerprint storage to requests that include the object, and pointing `previous_message_id` at any other request reports `previous_message_not_found`. The app therefore sends `diagnostics` on every turn, with `"previous_message_id": null` on turn 1.